**Some batch items print nothing at all**

*Odd one. My C# loop over Claude message batch results logs replies and logs errors, yet a few IDs never show up in either log. It's an `if` on `TryPickSucceeded` and an `else if` on `TryPickErrored`.*

That is the usual branching shape in the Anthropic C# SDK, but it covers only two of the four outcomes. A canceled or expired result matches neither branch and falls through silently. Add checks for `TryPickCanceled` and `TryPickExpired`:

```csharp
if (item.Result.TryPickSucceeded(out var ok))
{
    // read ok.Message.Content
}
else if (item.Result.TryPickErrored(out var failed))
{
    Console.WriteLine($"{item.CustomID}: {failed.Error.Error.Type.Raw()}");
}
else if (item.Result.TryPickCanceled(out _))
{
    Console.WriteLine($"{item.CustomID}: canceled");
}
else if (item.Result.TryPickExpired(out _))
{
    Console.WriteLine($"{item.CustomID}: expired");
}
```

`item` is the loop variable from `ResultsStreaming`.